**`registry.npmjs.org` in Claude Code**

`registry.npmjs.org` is the npm package registry, and Claude Code needs it in three situations. Plugin installs use it, both to fetch plugin packages whose source is npm and to install the Node.js package dependencies of plugins. MCP servers launched with `npx` use it. Installing Claude Code itself through npm or bun also uses it as the package registry, unless the organization mirrors the registry.